**Q: My Claude Tag inventory script loops over every workspace and lists its channels. What could it miss on Enterprise Grid?**

Company-wide channels are the gap. When a channel is shared with a whole Slack Enterprise Grid, the Claude Tag API (beta, Claude Enterprise only) can store it under the Grid's Slack ID instead of under any workspace's ID, so a per-workspace loop may never see it. Add one more List Slack Channels call and pass the Grid's Slack org ID, the identifier starting with `E`, as `slack_workspace_id` (`slackWorkspaceId` in Java, `slackWorkspaceID` in PHP, `SlackWorkspaceID` in C# and Go). Channels stored this way carry that same Grid ID in their `slack.workspace_id` field.